**Q: Checking my understanding of the `supplier-quote-request` skill in Claude for Manufacturing: with export-controlled data, it stops before it even builds the package, not just before the emails go out?**

That is correct. The restricted-data gate in this skill from Anthropic's plugin blocks before the RFQ package (the request for quote that goes to suppliers) is assembled, rather than before it is sent. The skill's quick start lists it as a hard stop for ITAR or export-controlled data.

The gate comes up in Step 2 of the workflow, alongside the other hard stop, a mismatch between the drawing revision and the ERP item master. Both are described in the skill's `reference/hard-stops.md` file, which Claude is told to read at that step.